**Why a hosting check run can stop after a plain GET**

If a plain `GET` for a Server Card returns `400`, `404`, `405`, `406` or `410`, the MCP Inspector web client (2.21.0 and later) concludes that the host offers no card and skips what remains of the run. A 2xx status is what counts as reachable. Beyond reachability, the Inspector examines the card's schema, its media type and whether HTTPS is used. A Server Card is a remote MCP server's JSON description, and these four checks make up the **Document** group of the **Server Card Hosting Checks** report.